Building an argument and acknowledging counterevidence is where analysis questions should lead in a high school social studies lesson. Students at this level work through challenging secondary as well as primary sources, doing the sourcing, contextualizing and corroborating themselves. They learn background from complex texts while taking notes and synthesizing, and college-level or discipline-specific terms get only a quick review or are assumed. That guidance is the 9–12 grade band in the `k12-lesson-plan-creation` skill, part of Anthropic's anthropics/k12-teacher-skills repository.